A developer who submits a change to Anthropic's claude-tag-plugins repository takes on no duty to support that change afterward. Three choices are open: help at no cost, charge a fee for help, or offer none. Support is expected only to the extent the contributor desires to give it. This rule is the opening part of Section 6, "Support and Warranties", in the project's Individual Contributor License Agreement v2.2, the file CLA.md.